Two bounds govern the thinking budget when OpenAI SDK code calls a model such as Claude Sonnet 4.6 through Anthropic's OpenAI SDK compatibility layer. The floor is 1,024. The ceiling is the request's `max_tokens` or `max_completion_tokens`, whichever was set, and the budget has to stay strictly below it. A request with `max_completion_tokens` at 3,000 could therefore use 2,000 but not 3,000. The value goes in `thinking` as `{"type": "enabled", "budget_tokens": N}`. This setting is for models outside the group of Claude Mythos Preview and Claude 5 and later, which omit the field.